**How to add an organization resource to a Managed Agents configuration in Terraform**

You already manage Managed Agents resources on the Claude API with Anthropic's Terraform provider, and now you want the same configuration to own an organization resource such as a workspace. Rather than widening the credential you have, add a second provider block so that each block holds only the access it needs.

**Step 1. Create the organization-level profile.** An organization admin runs `ant auth login --profile admin --scope org:admin`.

**Step 2. Restore a workspace login.** That command left `admin` as the active profile, and at a terminal the default (unaliased) block follows the active profile. Switch with `ant profile activate default`. When no `default` profile exists, use `ant auth login --profile default` in its place.

**Step 3. Declare the aliased block.** Its `profile` names the admin profile. Leave `workspace_id` out, because this block can't set it.

**Step 4. Route each organization resource or data source to it** with a `provider` line:

```hcl
provider "anthropic" {
  alias           = "admin"
  organization_id = var.organization_id
  profile         = "admin"
}

resource "anthropic_workspace" "research" {
  provider = anthropic.admin
  name     = "research"
}
```

A module selects a block through the plural argument `providers`, as in `providers = { anthropic = anthropic.admin }`. The `managed-agents/multiple-identities` example in the `anthropics/terraform-provider-anthropic` repository shows aliased blocks in full, with one module used twice.

**Step 5. Leave the agent resources as they are.** Having no `provider` line, they stay on the default block and land in the workspace where its credential acts. That workspace must exist before the plan runs, so it can't be the one this apply creates.